Hana wrote a small pipeline in which one program produces the identifiers and filters that the next command needs. To hand them to Anthropic's command-line tool, she has been capturing each value in a shell variable and splicing it into the command line, which gets fragile as the values multiply.

The `ant` CLI can take those values through a pipe. Version 1.5.0, released on 2026-05-04, added support for passing path and query parameters over stdin, the standard input stream that a piped command reads. Path parameters are values that form part of a request's URL path, and query parameters are values in the URL's query string. With `ant` CLI 1.5.0 or later, Hana can send both kinds to the `ant` command on stdin. Versions 1.4.0 (2026-04-28) and earlier predate this support.